Priya builds the checkout pages for a small online shop and lets Claude Code write much of the code. Her reviewer keeps sending pull requests back with the same notes: a query open to injection here, an unsafe DOM call there. She wishes these problems were fixed before anyone else saw them.

The security-guidance plugin for Claude Code is made for this. It has Claude review its own code changes for common vulnerabilities while it works, including injection, unsafe deserialization and unsafe DOM APIs, and fix what it finds in the same session. The problems get handled before the code reaches a pull request, so less security review falls to Priya's human reviewer downstream.

She installs it at the Claude Code prompt:

```text
/plugin install security-guidance@claude-plugins-official
```

After installation the plugin runs automatically.